**Q: I just removed our AWS role from Claude Tag's Federated agent access. Is access gone immediately, or should I expect a lag?**

Expect a lag, in two parts. When you remove a cloud role or an authorization server from Federated agent access, Claude Tag stops using it within about a minute, rather than at once as with a gateway. Separately, these systems work by token exchange: Claude presents its signed identity token and receives one of the system's own credentials. A credential from an exchange that happened before the removal stays valid with AWS until it expires. The same holds for a credential issued by Google Cloud or by your authorization server.